An internal tools developer is adding a search box where colleagues type the name of an integration to see its usage in Claude. They will type what they remember, such as "GitHub MCP", with inconsistent capitals, and he worries about empty results.

He can pass the name to the `connector_name` filter of the Claude API's Get Connector Usage endpoint:

```
GET /v1/organizations/analytics/connectors?date=2026-03-10&filter[]=connector_name:GitHub
```

A `filter[]=connector_name:{value}` filter matches case-insensitively. A display name such as 'GitHub MCP' also matches its normalized stored form, 'github'. Some rows carry an opaque connector id in `connector_name` instead of a readable name, and for those rows the connector's display name, returned as `connector_display_name`, also matches. Display names are not unique, so his page should be ready for more than one row. The endpoint requires a Claude Enterprise plan and an API key with the `read:analytics` scope.